**One organization per project-filtered call**

Exactly one organization: that is the scope the Claude Compliance API demands when you list remote sessions by project in the new projects experience. If your Claude Enterprise Compliance Access Key can read three organizations, the default scope spans all three and the call fails with a 400. Naming two organizations fails the same way. Look up the project's `organization_uuid` and add it, alone, as `organization_ids[]` next to `project_ids[]` on `GET /v1/compliance/apps/sessions/remote`, as in these cURL arguments:

```bash
--data-urlencode "organization_ids[]=91012d09-e48b-438e-a489-1bebfd8fa6f9" \
--data-urlencode "project_ids[]=chan_01Hq7ZkXw3Tn5vB8mRc2LdPy"
```